Which tools belong in the base layer? A language-flashcard company asks this as it builds one sandbox image for a deck-editing agent, to be used on plain containers now and on Kubernetes later. For workers of a self-hosted Claude Managed Agents server, every custom image needs four packages regardless of where it runs:

- Git, version 2.38 or later
- `curl`
- `jq`
- ripgrep, which the worker's `grep` tool uses for its searches

Kubernetes adds a fifth: an `nc` that supports `-z`, `-w`, and IPv6. The sandbox's startup checks use it, so the team should confirm that the `nc` it installs has all three before the move. It should also check the Git version in its base image. Packages are only part of the image, which also needs the shell settings and the scripts `cma-with-repositories` and `cma-with-egress`.